Claude Opus 4.8 and Claude Haiku 4.5 were the models offered on Azure to start, when Claude in Microsoft Foundry became generally available. Both were made available in the Messages API. Anthropic said that they came with core capabilities and named prompt caching and extended thinking as examples of those capabilities.